**What reinstalling the sandbox chart keeps and erases**

Reinstalling the sandbox chart is a recovery procedure for self-hosted Claude Managed Agents on GKE, used when the cluster removed Agent Sandbox `v1alpha1` before an environment was switched to `v1beta1`. The reinstall erases Helm's history for that release. It keeps the sandboxes, their volumes, and the network policies. No session gets a sandbox until the reinstall is done.